**Q: Shrink wants to remove a rule I added to my openshell-policy profile yesterday. Why would it do that?**

Shrink has no idea how old a grant is. In the openshell-policy reference of anthropics/claude-quickstarts, shrink produces a diff of `policy.yaml` removing access that sessions stopped using, and it decides by counting uses by rule name over its window. A grant added yesterday shows no use and is listed for removal. The same happens to a grant that promote, the step adding used access to the policy, renamed because the name was already taken. For that reason the README tells you to read the diff.